**Token endpoint: the two permitted locations**

**Token endpoint**, in the Tunnel OAuth configuration of a Claude Enterprise MCP tunnel, takes a URL from only two places. The first is any URL under `tunnel.anthropic.com`. The second is a URL on the same origin as the value in **Authorization endpoint**. Anything else is rejected by claude.ai, so an Owner who sees the field refuse an entry should replace it with an address from one of those two locations.